A prompt cache hit, where a later request reads content stored by an earlier one, gives no exemption from the long-prompt prices of Claude Haiku 5.5. If the request's prompt totals more than 100,000 tokens, the higher prices apply even though some of it was served from cache. The decision is made separately for each request. Calls that were already billed keep the prices they were charged, whatever size a later request reaches.